**`ENABLE_CLAUDEAI_MCP_SERVERS=false` and the MCP OAuth paste fallback**

`ENABLE_CLAUDEAI_MCP_SERVERS` is a Claude Code environment variable added in version 2.1.63 (February 28, 2026). Setting it to `false` opts out of making claude.ai MCP servers available.

```bash
export ENABLE_CLAUDEAI_MCP_SERVERS=false
```

That release made a second MCP change: a manual URL paste fallback during MCP OAuth authentication. If the automatic localhost redirect doesn't work, the user can paste the callback URL to complete authentication.